# Following one prompt through the Claude API

Suppose an application sends Claude a paragraph to summarize. What Anthropic keeps afterwards depends on a few forks along the way.

**At the default path.** Conversation content, meaning the prompt and Claude's output, is not retained by default.

**At the model fork.** Models that Anthropic classes as Covered Models depart from that default. They require 30-day retention, and the requirement lifts only for an organization that qualifies to use them with zero data retention (ZDR).

**At the feature fork.** Some features can do their work without storing prompts or responses, and those might be eligible for ZDR. Others cannot function without storage. For these, Anthropic holds only what is technically necessary, purges it on the shortest practical time to live (TTL), and aims to give the customer control over the duration. A TTL is the period after which stored data is removed. No single number applies everywhere: the page that documents a given feature says what that feature holds and gives the duration when a specific TTL exists.

**At the arrangement fork.** If the organization has legacy zero data retention (Legacy ZDR) and the request falls under it, the paragraph and its summary are not stored at rest after the response comes back. Two exceptions remain, which are storage needed to comply with law and storage needed to combat misuse. The zero data retention article on privacy.claude.com describes what Anthropic still retains under such an agreement.

**On every path.** Whatever was retained, for whatever reason, is never used for model training unless the customer has given express permission.